Priya maintains an internal coding assistant that forty colleagues run on their own machines. To get prompt cache reuse she considered forcing everyone to clone the repository into the same folder under the same username.

The Claude Agent SDK has an option for this. On the `claude_code` preset object, which selects the Claude Code CLI's system prompt, she sets `excludeDynamicSections: true` in TypeScript (v0.2.98 or later) or `"exclude_dynamic_sections": True` in Python (v0.1.58 or later).

```typescript
const systemPrompt = {
  type: "preset",
  preset: "claude_code",
  append: "Follow the team's coding standards.",
  excludeDynamicSections: true
};
```

The per-user context moves into the first user message. Only the static preset and the `append` text, her added instructions, stay in the system prompt, so identical configurations share a cache entry across users and machines. The cost is that Claude may follow its auto memory guidance less consistently from a user message.